**Drawing facts on the missing register**

The missing register, in the intake form contract of Anthropic's claude-for-manufacturing plugin, takes two drawing facts when they are absent or in doubt. One is a drawing with no revision, since the quote has to say which revision it is priced to and nobody can. The other is a change the customer mentions as pending, such as "engineering may open up the bore in the next rev". That is recorded as a risk to the revision being quoted, sourced to the customer's words, because a quote priced to a revision about to be replaced is priced to the wrong part.